**My understanding is that Udemy Business MCP is built for employees learning on the job. Have I got that right?**

That matches how Udemy presents it. In its listing on the Claude plugin marketplace, Udemy names employees as the users of Udemy Business MCP, the plugin that brings Udemy's skills development platform into AI tools. Udemy says that employees discover and access "expertly curated courses" by way of personalized search and recommendations. The result, in Udemy's wording, is "just-in-time learning in the flow of work with enterprise-grade security and scalability." The statements about curation, security and scalability are Udemy's claims about its own product.